**After my action saves an expense in the claude-agent-sdk-demos email agent, how do I get the refreshed dashboard to show, and what should I return if something throws?**

The `add_expense` example in the UI State and Components Specification for the email agent in `anthropics/claude-agent-sdk-demos` covers both paths. On success, the TypeScript handler returns `success: true`, a message, and a `components` array with one entry: a timestamp-based `instanceId`, the `spending_chart` template as `componentId`, and the `stateId` it just wrote. On failure, the catch block records the error through `context.log` and returns `success: false` with an error message.

```typescript
try {
  const stateId = 'financial_dashboard';
  // ...read, modify and save the state
  return {
    success: true,
    message: `Added $${params.amount} expense in ${params.category}`,
    components: [{
      instanceId: `comp_${Date.now()}`,
      componentId: 'spending_chart',
      stateId
    }]
  };
} catch (error) {
  context.log('Error adding expense', { error: String(error) });
  return {
    success: false,
    message: `Failed to add expense: ${(error as Error).message}`
  };
}
```